An interrupt can close a custom tool call in Claude Managed Agents before the tool has started, and the simple TypeScript streaming loop does not account for that. This loop reads one stream and, for an `"ask"` call, waits for approval, sends `user.tool_confirmation`, then executes the tool. If the interrupt lands during the wait for approval, for example, the tool still runs. The reference custom tool loop handles the case. It tracks each call's state from the session's own events, passes an `AbortSignal` to your tool and approval functions, and needs `@anthropic-ai/sdk` 1.19.0 or later.